Running the same Claude cost report twice can give different totals if its range extends past the point where data is complete. To steady the output of the beta Usage and Cost Analytics API, note the `data_refreshed_at` in a response and keep `ending_at` no later than that. Even then, a closed month may be revised afterward, which is why the invoice is the place to find what was billed.